The discover-brand skill belongs to Brand Voice, a plugin in the Claude marketplace. It orchestrates autonomous discovery of brand materials across enterprise platforms. Its description names nine of them: Notion, Confluence, Google Drive, Box, SharePoint, Figma, Gong, Granola and Slack. It sits alongside two other skills in the plugin, brand-voice-enforcement and guideline-generation.